**Memo to a new Organization Admin: before you accept the terms in the Claude Console**

Once Anthropic confirms that our organization is eligible for Enterprise Frontier Safeguards (EFS), you accept the terms on the Programs page in the Claude Console. EFS is in beta. It provides Zero Data Retention for Claude's most capable models, and here is what your acceptance involves on Claude Platform.

*One acceptance, two things.* The document is called the EFS and Enterprise Data Controls terms, and accepting it gives us both. For EFS, that access extends only to organizations that don't process protected health information (PHI), and a Business Associate Agreement doesn't change this.

*EFS brings ongoing work.* We set up customer-owned storage, a bucket in our own cloud account that holds Sealed Safety Data: prompts, responses, and model reasoning, encrypted in Anthropic's format and unreadable to us. We also review Safety Cases, the cases that automated safety monitoring flags. Anthropic sends them, and our team receives, investigates, and answers them, because Anthropic Human Review is always off under EFS.

*EFS takes the whole workspace.* It can't be aimed at one model or one request. When it takes effect for a workspace, all requests to all models there are under it.

*Human review can also be turned off without EFS.* For a workspace on Anthropic-managed storage, turning off Anthropic Human Review is an Enterprise Data Controls option. Be aware that doing so can turn on Access Transparency. Such a workspace is not on EFS, because Anthropic keeps encrypted copies of its prompts and responses.

EFS is not a HIPAA-eligible service, so PHI must never be sent to an EFS workspace.